**Two trends in our Agent Skill evals: one Skill's trigger scores are sliding, and two others keep fighting over the same requests. Should I deprecate all three?**

Neither signal calls for deprecation yet, and each has its own remedy. For declining trigger accuracy, meaning the Skill is getting worse at activating on the right queries and staying inactive on unrelated ones, update its description or its instructions.

The pair competing for requests has a coexistence conflict. Either narrow the descriptions or consolidate the overlapping Skills. If you consolidate, merge only when the combined Skill's evaluations confirm performance equivalent to the ones it replaces.

Deprecation is the response to failures that persist across updates. Any revised version should pass the full evaluation suite before you promote it.